An MCP server, built on the Model Context Protocol, exposes its capabilities to Claude in three forms:

- **Tools** are actions Claude can perform, such as search, create, and modify.
- **Resources** are data Claude can access, such as files, documents, and records.
- **Prompts** are predefined interactions for specific tasks.

These three forms apply whether the server runs locally on the user's device or remotely on the internet.